**Q: I've managed large support teams for years, and I recall Lightspeed being Intercom's enterprise example, with AI touching nearly every conversation. Do I have that right?**

Yes. Anthropic's case study on Intercom cites Lightspeed as a large enterprise that shows how Fin, Intercom's Claude-powered AI agent, can scale while maintaining quality. It says Lightspeed's AI system was involved in 99% of conversations. Involvement differs from resolution: across its global support operations, Lightspeed achieved resolution rates of up to 65% while keeping customer satisfaction scores stable. According to the case study, that AI involvement let Lightspeed's support agents close 31% more conversations daily while reducing training time and costs to serve.